The Zoom Video SDK for Android 2.5.0 package, distributed as `zoom-video-sdk-android-2.5.0.zip`, includes `mobilertc.aar` along with sample modules. This description of its contents comes from the Android versioning reference in the partner-built Zoom plugin for Claude, where it appears under the heading "Package evidence".